**Approving or rejecting a project's MCP servers in Claude Code**

When a project includes a `.mcp.json` file of MCP servers, Claude Code settings can decide which of them are accepted. To reject particular servers, use `disabledMcpjsonServers`. To approve only chosen ones, use `enabledMcpjsonServers`. To approve all of them with no prompt, use `enableAllProjectMcpServers`. Each key works in `~/.claude/settings.json`, `.claude/settings.json`, `.claude/settings.local.json`, or the managed settings an organization deploys.